**Unit conventions after a "just the number" question**

*On Claude Sonnet 5.6, users ask for a bare total, and I append a system message with our rounding rules after their question. Is that layout safe?*

That layout carries a known risk on Claude Sonnet 5.6. When a question asks for only a calculation's result, a mid-conversation system message with instructions or reference text directly after it can lead to a wrong answer.

Move the rules into the user message itself, ahead of the question:

```json
{
  "role": "user",
  "content": "Round to two decimal places. What is 17.5% of 2,348? Give only the result."
}
```

Reference material, such as conversion factors, gets the same treatment in the Messages API request: same user message, before the question, with no system message trailing it.